Primary owner is the Claude Enterprise role with no restriction on scope selection: whoever holds it can place any scope (permission) on an Enterprise Admin API key. The organization owner role is narrower in two ways. It is limited to Compliance API scopes, and it is limited to keys for the owner's own organization. Everything outside those two limits, such as `read:analytics`, `write:members`, or a key for a different organization, goes to the primary owner as a request.